An associate gets a profit and loss sheet back from his director covered in comments. One year header reads "2,021", nobody can tell whether figures are in thousands or millions, and subtotals look like ordinary rows.

The datapack-builder skill, in the Investment Banking plugin of Anthropic's financial-services GitHub repository, sets formatting rules for the Historical Financials tab, the income statement in its Excel workbooks. It tells Claude to place years as columns in text format (2020, 2021, 2022), because text format prevents a comma from being inserted into a year. Units, either $ millions or $ thousands, are specified clearly at the top. All financial data uses accounting format, and all numbers are right-aligned. A single underline goes above subtotals, and a double underline goes below net income. Each of the director's three complaints is covered by one of these rules.